**How to read Code Review findings on a GitHub pull request**

These steps apply to repositories where your Claude organization has turned on Code Review, the managed service in which Claude reviews pull requests.

1. **Get the overview.** Open the pull request's **Checks** tab and select **Claude Code Review**. The findings appear in a single table sorted by severity. The table also lists any finding whose inline comment GitHub rejected, so it can show items that you won't see as comments.

   | Severity | File:Line | Issue |
   | - | - | - |
   | 🔴 Important | `src/auth/session.ts:142` | Token refresh races with logout, leaving stale sessions active |
   | 🟡 Nit | `src/auth/session.ts:88` | `parseExpiry` silently returns 0 on malformed input |

2. **Sort your work by severity.** A 🔴 Important finding is a bug to fix before merging. A 🟡 Nit is minor but worth fixing. A 🟣 Pre-existing finding is a bug that the codebase already had before your pull request.

3. **Look at the code in context.** Switch to the **Files changed** tab. When a finding has a line but wasn't posted as an inline comment, it shows there as an annotation on the affected lines. Red marks Important findings, yellow marks nits, and gray marks pre-existing bugs.

4. **Check the reasoning.** Expand the collapsed **Why this was flagged** section on a finding to learn why Claude raised the issue and how it verified the problem. The section is present when the review recorded its reasoning, so some findings may not have it.